**Moving an Alpine install of Claude Code off the week-old channel**

An Alpine Linux user whose Claude Code came from the apk `stable` channel runs a version that is typically about one week old. Getting releases on the day they ship requires changing repositories, because apk installations pick their channel by repository and not by the `autoUpdatesChannel` setting. First drop the stable entry:

```sh
sed -i '\|downloads.claude.ai/claude-code/apk/stable|d' /etc/apk/repositories
```

Then append the replacement, which is the `latest` channel's URL:

```sh
echo "https://downloads.claude.ai/claude-code/apk/latest" >> /etc/apk/repositories
```